**Having a Claude conversation that stays out of memory and history**

For a conversation that Claude won't remember and that won't appear in chat history, click the ghost icon at the upper right when starting a chat outside a project. Users on Free, Pro, Max, Ultra, Team and Enterprise plans all have it, and remembering resumes for later conversations once that chat is closed. Team and Enterprise members should note that such a conversation is not hidden from the organization: it is kept at least 30 days for safety purposes, falls under existing retention policies, and reaches owners through data exports. This mode is called an incognito chat.